Anthropic's financial services guide to building autonomous AI agents illustrates multi-agent use of Model Context Protocol (MCP), Anthropic's open framework for connecting agents to tools and data, with an example private equity due diligence workflow. A Market Analysis Agent connects to a FactSet MCP server to gather sector trends and comparable transactions. A Financial Modeling Agent accesses internal data warehouses through enterprise MCP servers to build valuation models. A Risk Assessment Agent queries compliance databases and regulatory feeds to identify potential issues. A Synthesis Agent then aggregates insights from all the specialists to generate investment committee materials.